**Waiting for verification** and **Verification failed** are two statuses on the **Linked accounts** page of Claude Platform's Verification Portal, and both mean that the cloud account (AWS, Google Cloud or Azure) isn't linked yet. Open the account and click the matching button: **Continue verification** for the first status, **Retry verification** for the second. An unfinished attempt is stored only in your own browser until verification succeeds, which is why other admins see the account as not linked.